The provider's `client` option in NextAuth.js v4 is the place to declare which algorithm the library expects on ID tokens from Sign in with Claude (beta). Inside that option, set `id_token_signed_response_alg` to `ES256`. NextAuth.js v4 then accepts tokens signed with ES256, the algorithm Anthropic uses for an app until it is switched to RS256 in the Claude Console. The option changes only what NextAuth.js accepts, not how Anthropic signs.